Before ordering genes for a panel of designed binders, a founder on a tight budget worries that many of them will never be produced by the cells at all.

The thresholds reference of Anthropic's binder-gauntlet skill points to what it calls the one large public test of expression for modern de novo minibinders: round 2 of the Adaptyv EGFR competition. There, 378 of 400 designs expressed. That high rate came after designers had added an expression proxy, a computed stand-in for whether a protein will express, so it describes designs that had been screened in this way.

The competition also produced a practical step. Adaptyv's blog posts on the competition recommended SolubleMPNN as a final check. The founder can include an expression proxy during design and run that check before ordering.